A craft brewery's developer already keeps a cost spreadsheet for Messages API calls and is now building a hop-supplier scouting agent on Claude Managed Agents. He wants to know which rows he can reuse.

These pricing rules carry over to Managed Agents sessions:

- Tokens are billed at the standard rates of the model.
- Prompt caching multipliers apply identically. The cache read price differs by model, so he looks up the one he uses.
- Web search inside a session costs $10 USD per 1,000 searches.
- Fast mode premium pricing applies when `model.speed` is `"fast"`.
- The data residency multiplier of 1.1x applies when `model.inference_geo` is `"us"`.

One row has to go: the Batch API discount does not apply, because sessions are stateful and interactive and have no batch mode. One row is new: session runtime at $0.08 USD per session-hour.